**Does ZDR start automatically once Anthropic approves my customer?**

*Question:* Our customer's user profile on the Claude API just turned `active` for the data retention exemption. I was about to email them that zero data retention is now on. Correct?

*Answer:* Not yet. Approval alone doesn't move any traffic. On this path you run two workspaces: one with zero data retention (ZDR) for approved end customers, and one with 30-day retention for everyone else. When the data retention exemption status is `active`, send that end customer's requests through the workspace with ZDR. ZDR applies only after you make that move, and you should tell the end customer so. If they serve Claude to their own customers, move only their internal use.